**Q: Anything to run before committing to anthropics/financial-services?**

The repository's CLAUDE.md says to run this first:

```
python3 scripts/check.py
```

The script does four checks. It lints every manifest. It verifies that all `system.file`, `skills.path` and `callable_agents.manifest` references resolve. It fails if any bundled skill copy under `agent-plugins/<slug>/skills/` has drifted from its source in `vertical-plugins/`. Finally, it rejects non-ASCII bytes in a PowerShell `.ps1` file that has no UTF-8 BOM (byte order mark). A hand edit that makes an agent's bundled skill differ from the vertical source is one way to fail it.